**What is the "prefix check" people mention with Claude thinking blocks, and why doesn't compaction trip it?**

On Claude models with preserved thinking, such as `claude-fable-5-2` or `claude-haiku-5-5`, earlier thinking blocks are checked against the conversation that produced them. That comparison is the prefix check.

Swapping older messages for a summary does alter the conversation. The check accepts that swap when the Claude API wrote the summary, through compaction (beta header `compact-2026-09-04`), so thinking in the turns you keep after the compaction block can stay valid. It can, rather than always does: every compaction since the thinking was produced must have run on a model with preserved thinking, the kept turns must follow directly and unchanged, and `system` and `tools` must match. A summary written by your own code isn't accepted, and kept thinking after it fails the check.